At month's end, a finance controller at an engineering company wants to know how much of the company's Claude spending belongs to each internal cost code. One total for the whole organization does not answer her question.

If her company is an eligible Claude Enterprise organization, Project tags gives her a breakdown. The feature lets people label projects, chats, and sessions with a code the organization already uses, such as a charge code. Most of the spend of that tagged work can then be seen by tag in two places: in organization settings, or through the API.

She should read the figures with one limit in mind. Anthropic describes the view as showing most of the spend by tag, so she should not assume that it accounts for the full amount.